**A setup script for telemetry export, step by step (Claude Platform on AWS)**

Consider a script that manages a telemetry destination under `/v1/organizations/telemetry_destinations`. It creates the destination with a `POST` to that path, which needs `CreateAccountTelemetryDestination`. Its `POST` to `/{id}/test` needs `TestAccountTelemetryDestination`. Reading the record back with `GET /{id}` takes `GetAccountTelemetryDestination`, and editing it with `POST /{id}` takes `UpdateAccountTelemetryDestination`. A `GET` on `/{id}/workspaces` requires `ListAccountTelemetryDestinationWorkspaces`, while a `GET` on the collection requires `ListAccountTelemetryDestinations`. Cleanup through `DELETE /{id}` depends on `DeleteAccountTelemetryDestination`. In an AWS IAM policy, these actions use the `aws-external-anthropic` service prefix.